**Error classes as types, and `package.json` imports**

Version 1.19.0 of the Anthropic TypeScript SDK, published on 2026-12-09, included two changes to the library itself alongside its API additions. The first let developers use the client's error classes as TypeScript types. The second allowed `package.json` to be imported from each of the SDK's packages.